During a release freeze, a deployment chatbot has to lose its `promote_build` tool, and afterward get it back. For symmetry with the code that adds tools, the developer plans to send the tool's whole schema in the withdrawal message, and worries that the name is then gone for good.

Neither holds on Claude Platform's Messages API. A `tool_addition` block may carry a complete `tool_definition`, but `tool_removal` identifies its target by reference:

```json
{
  "role": "system",
  "content": [
    {"type": "tool_removal", "tool": {"type": "tool_reference", "name": "promote_build"}}
  ]
}
```

The withdrawal applies from that point onward and can be undone. When the freeze lifts, another system message can re-offer the tool or define it again through `tool_addition`. All of this is in beta and works with the `inline-tools-2026-09-15` header on models that support mid-conversation system messages, such as `claude-sonnet-5-6`.